Anthropic supplies no client ID or secret when it asks for an access token on behalf of an agent in Claude Managed Agents, and the checks you run on the submitted JWT read both its header and its claims. An authorization server therefore needs to take RFC 7523 JWT bearer requests with no client authentication and expose the token's contents for inspection. These are the authorization server prerequisites for workload authorization grants, which are in beta.